Priya had approved her data folder and her usual connector actions in the standalone Claude Science app long ago. Since moving to Claude, it asks for approval again and can't see the folder.

Permissions given to the app don't carry over to Claude, so she sets them again in three places. She adds folders from the + menu in the Claude desktop app. She chooses Auto or Manual in the chat box. For connector actions, she picks "Always allow" when Claude asks, and the same choice is in Plugins or Customize > Connectors, whichever her sidebar shows. On Team and Enterprise, the admin may limit these options, so a missing choice there is a question for the admin.